A brewery's Java tool suggests food pairings with Claude, and a colleague has sent over a snippet of tracing configuration with the top of the file cut off. The IDE offers several similarly named classes from different libraries, and the developer has to pick the right packages.

Configuring OpenTelemetry tracing in the Anthropic Java SDK uses these four imports:

```java
import com.anthropic.core.RequestOptions;
import com.anthropic.core.opentelemetry.OpenTelemetryContentMode;
import com.anthropic.core.opentelemetry.OpenTelemetryOptions;
import com.anthropic.core.opentelemetry.OpenTelemetryRequestOptions;
```

Three of them are in `com.anthropic.core.opentelemetry`, while `RequestOptions` sits one level up in `com.anthropic.core`. `OpenTelemetryOptions` is what the client builder's `.openTelemetry(...)` receives. `OpenTelemetryContentMode` supplies values such as `CONTENT` for the nested `traces` options. `OpenTelemetryRequestOptions` carries the conversation ID for a single call, and it is placed inside `RequestOptions`, the second argument of `client.messages().create(...)`.